**Q: What was Assembled aiming for next, beyond automating tickets?**

Co-founder John Wang said in Anthropic's case study that Assembled, whose Assist product uses Claude, is "not just playing a deflection game." He called support time-consuming and expensive work, especially at a global scale. As an example of work in progress at the time, he said Assembled was using large language models (LLMs) "to take language barriers out of the global support delivery." The case study states the wider aim: through its work with Anthropic, Assembled wants to turn customer support from a cost center into a strategic advantage that builds stronger relationships between companies and their customers.